**Q: After running `/add-commerce-flow`, I still have to hook up the tools and write tests myself, right? I figured it only drops in a skill file.**

The skill is one of three things it handles. `/add-commerce-flow`, a command in the Claude Code plugin that ships with the Claude for commerce blueprint, adds a single flow to an agent you already have. First, it copies the skill for that flow. Second, it wires up the tools that the skill calls. Third, it writes the flow's first eval cases. Those cases are a starting set for the new flow. Building a whole eval suite, with a runner and a replay gate for CI, is the job of a different command, `/author-commerce-evals`.